Forgetting to identify the end customer on a Claude API request leaves that request unattributed, while sending a value the API can't parse or doesn't recognize gets it rejected with a `400`. A third mistake affects the conversation itself: changing partway through to or from the ID of a `passthrough` customer, meaning a company that buys API access from you, can cost it its earlier thinking blocks. All three cases concern the `uprof_` user profile ID.